**The life of the Deal Desk coordinator, step by step**

Deal Desk, a Claude Managed Agents workshop sample from Anthropic's `anthropics/cwc-workshops` repository, is run by a coordinator agent whose version changes during the workshop. The sequence below follows it.

**Preparation.** The participant runs `cp .env.example .env` and fills in `ANTHROPIC_API_KEY`.

**First provisioning, v1.** Running `./bin/setup.sh` provisions the environment, sub-agents, memory store, files and the coordinator. The coordinator starts at v1 without a roster, which is the list of sub-agents attached to it. The script saves the IDs into `.env` and copies that file into each app. From here, `cd starter && bun install` followed by `bun dev` serves the app at http://localhost:3000.

**Roster added, v2.** Mid-workshop, the participant runs `./bin/enable-multiagent.sh`. It attaches the sub-agent roster, and the coordinator becomes v2.

**New sessions.** Since the workshop's sessions always take the latest agent version, those created after the script has run receive the roster. The full design is a coordinator that delegates to four research sub-agents in parallel, draws on prior-deal lessons in a memory store, can reach Linear by way of MCP and a Vault, and emits a graded investment thesis.

**Provisioning again, back to v1.** A second run of `setup.sh` reuses existing IDs rather than creating duplicates, because the script is idempotent. The coordinator is the single exception and is recreated fresh at v1 on every run. The reason lies in the Managed Agents API: `agents.update` cannot remove a `multiagent` block that already exists on an agent.